A photographer, Sam, asks Claude to reorganize a cluttered project folder and turns off the check-ins so the job can run without him. Partway through, Claude stops anyway and asks whether it may permanently delete some duplicate files. Sam looks for a way to silence the question.

None exists. Claude Cowork has two permission modes: "Ask before acting", the default, where Claude pauses before actions that touch the outside world, and "Act without asking", where it skips those pauses. Permanent deletion is treated the same in both. Claude always asks before permanently deleting a file, and that prompt can't be skipped.

Sam's choice of "Act without asking" affected things like sending emails, posting messages and sharing files. For the duplicates, he has to answer the prompt himself before Claude permanently removes anything.